**Claude Code managed settings in the Anthropic TypeScript SDK**

An organization's Claude Code managed settings are reached through a beta namespace of the Anthropic TypeScript SDK (anthropic-sdk-typescript): `client.beta.organization.claudeCode.managedSettings`. Three sub-resources hang off it, named `configuration`, `rbacGroups` and `rbacGroupDefault`, and each one corresponds to HTTP paths that begin with `/v1/organizations/claude_code/managed_settings/`. RBAC stands for role-based access control.

Two of the three behave as single objects, which means their methods need no identifier. The `configuration` resource offers `retrieve({ ...params })`, a GET to `/v1/organizations/claude_code/managed_settings/configuration`, and `update({ ...params })`, a POST to that same path. Either call yields a `BetaClaudeCodeManagedSettingsConfiguration`.

The `rbacGroupDefault` resource, which holds the RBAC group default, follows the same pattern. Its `retrieve({ ...params })` sends a GET to `/v1/organizations/claude_code/managed_settings/rbac_group_default`, its `update({ ...params })` sends a POST there, and both return `BetaClaudeCodeRBACGroupDefaultManagedSettings`. The path segment is singular and written in snake case, whereas the SDK property is camel case.

The third resource, `rbacGroups`, is a collection with entries for individual RBAC groups. Calling `rbacGroups.list({ ...params })` issues a GET to `/v1/organizations/claude_code/managed_settings/rbac_groups`. The result is a cursor-paginated page of summaries with the type `BetaClaudeCodeRBACGroupManagedSettingsSummariesPageCursor`.

In the code below, `client` is an SDK client and `params` stands for each call's request parameters.

```ts
const settings = client.beta.organization.claudeCode.managedSettings;

const config = await settings.configuration.retrieve({ ...params });
const groupDefault = await settings.rbacGroupDefault.retrieve({ ...params });
const summaries = await settings.rbacGroups.list({ ...params });
```